How does an alias work on Claude Platform, and what about a pinned snapshot? Questions like these can come up when a team changes the model ID in its code, for instance while moving from Claude Mythos 5 to Claude Mythos 5.2, the current Mythos model. The explanation of model IDs, aliases, and pinned snapshots is kept at https://platform.claude.com/docs/en/about-claude/models/model-ids-and-versions, under the title "Model IDs and versioning".